The finance lead at a property-management firm logs in to lift the monthly restriction on a tenant-letter drafting tool that a colleague connected during its trial. The option isn't there, and she asks the vendor whether her role is the problem.

Her role isn't the cause. The tool uses Linked billing (Claude Platform OAuth, in beta), which bills its Claude usage to the firm's organization, bounded by a monthly spend cap. Going without a cap is possible only while the app is live. Then the approval page offers **Continue without a limit**, and the cap can be removed in the Claude Console. While the app is in testing, in review, or not approved, neither option exists. The rule binds the person who links and the customer's Admin and Billing members alike, so she has to wait until the app is live.